**Q: Filing a firewall change ticket for the MCP tunnel Helm chart. What exactly goes on it?**

List two outbound destinations from the Kubernetes cluster:

| Destination | Port | Protocol |
| --- | --- | --- |
| `api.anthropic.com` | 443 | TCP |
| Tunnel edge | 7844 | TCP and UDP |

Write both protocols explicitly on the second line. The requirement for the tunnel edge covers 7844 over TCP and over UDP, so a ticket that approves TCP alone does not meet it. Both entries describe traffic leaving the cluster. This applies to MCP tunnels on Claude Platform, which are in research preview and need an access request before you can use them.